Both TTL (time-to-live) options in Claude prompt caching run out when more than an hour separates the starts of requests that share a prefix. The 1-hour entry expires just as the 5-minute one does, so neither setting helps directly. Two approaches remain. A developer can pre-warm the cache, sending requests on a schedule so that the prefix is stored when real traffic arrives, or can accept the cold miss, where the next request finds no entry to read.